Luis looks after the Macs at a federal office and keeps a recurring calendar reminder: whenever the available models change, review the Jamf profile for Claude Desktop and redeploy it. He assumes that the list users choose from is stored on each device.

That reminder can go. When Claude Desktop is connected to Claude for Government, new and retired models are reflected in the model picker, the in-app list where a user selects a model, without any change to the device's configuration profile. The profile supplies the address of Claude for Government and, on managed devices, hides the claude.ai sign-in option. Model access is controlled through seat tiers instead.

One exception does fall to Luis: a model can need a newer version of Claude Desktop. If users are missing a new model, he should check the installed app version and their seat tier, and leave the profile as it is.